**Q: Is it true the claude-for-legal privacy plugin marks all its citations as unverified if I haven't hooked up a research tool?**

Yes. In the privacy-legal plugin, the cold-start-interview skill tells Claude to prompt you to connect a research tool before your first data processing agreement (DPA) review or privacy impact assessment (PIA). The prompt spells out the difference: "Without one, I'll flag every citation as unverified — with one, I verify them against a current database."

How you connect the tool depends on where you work. In Cowork, you do it under Settings → Connectors. In Claude Code, you authorize the tool when a skill prompts you.